**Help desk questions: announcements and plugins in Claude Desktop on 3P**

*Why did a new employee see no role question or guided setup at first start?*
Check the managed-configuration key `disableFeatureDiscovery`. When it is on, Claude Desktop skips the first-start role question and the guided setup of plugins and connectors that follows. The employee can run `/setup-claude` to start the guided setup.

*Why does nobody get a "What's new" nudge after updates?*
The same key hides unprompted feature announcements, which covers that nudge and new-feature tips. It is a boolean labeled "Hide feature announcements", defaults to false, and exists since version 1.21459.0. Users can still open the release notes.

*Where do the marketplaces on the Plugins page come from?*
Administrators list them in `allowedPluginMarketplaces` ("Plugin marketplaces", since version 1.17377.1), an array of objects that each point to a Git repository or a hosted `marketplace.json` file.

*A plugin vanished and stopped working for one team. Can configuration do that?*
Yes. An entry's `plugins` map sets installation for single plugins to `available`, `auto_install`, `required` or `not_available`. The last value hides a plugin and stops it for users who have it. The name `*` applies a value to all the other plugins, and anything that no name or `*` covers is available unless the organization's own server marks it.

*Why do the per-plugin settings have no effect?*
Three things are worth checking. `installationPreference` must be `by_plugin`, or the entry is dropped. Names must match `marketplace.json`, capitals included. The device must also be updated, because an older version adds no plugins and keeps those it has, which is why all devices should be updated before the map is deployed.